**What a `navigate` handler should accept and refuse**

`navigate`, a member of Claude's browser use tool (`browser_toolset_20260801`), takes a `url` input that the application's handler must vet. The handler accepts the history keywords `"back"`, `"forward"` and `"reload"`, and treats a URL without a scheme as `https://`. It then parses the URL and returns an error result for any scheme other than `http` or `https`, such as `javascript:`, `file:`, `data:` or `chrome:`. The check should use a URL parser instead of a string prefix. The API doesn't filter the URLs Claude opens, so it can't reject one on the application's behalf.